Leave/end handling is the fifth of six steps in the Zoom Meeting SDK lifecycle for macOS, according to the Zoom plugin in Anthropic's `knowledge-work-plugins` repository. One step remains after it: SDK cleanup and process teardown, which is the sixth and final step. Together these two steps close the core sequence that begins with app startup and SDK initialization.